To stop a guarded action from going ahead when the hook guarding it fails its call, the Claude Agent SDK for TypeScript offers a setting for hooks of the `mcp_tool` kind. It has been part of the `Settings` type since release 0.3.328. The value that causes the blocking is `"block"`, and the field that takes it is named `onFailure`:

```ts
onFailure: "block"
```